**What the `auto` policy relies on (Managed Agents custom tools)**

The `auto` value of `permission_policy` on a Claude Managed Agents custom tool, a tool that your application runs, relies on that tool's name and description. For this reason the description should state what the tool changes. In the definition below, the description names the effect of a call:

```json
{
  "type": "custom",
  "name": "update_ticket_status",
  "description": "Change the status of a support ticket, replacing its current status.",
  "input_schema": {
    "type": "object",
    "properties": {
      "ticket_id": { "type": "string" },
      "status": { "type": "string" }
    },
    "required": ["ticket_id", "status"]
  },
  "permission_policy": { "type": "auto" }
}
```